**What's the expiry on Access Transparency log data? I assumed 6 years, or sooner if the org gets deleted.**

Six years is the Activity Feed's retention, and it governs Access Transparency events on that feed. The transparency log (in beta) is different: it never expires, and Anthropic does not delete its entries. It survives your organization leaving Access Transparency, and it survives the organization's deletion as well. Removing entries is precisely the change the log was built to detect.

One consequence is easy to miss. Entry bundles store each event's leaf fields, the documented fields serialized into the log, so those fields last as long as the log does. You can't remove them yourself either, since the log's endpoints are read-only.